An inbox filter is the only watchdog at a regional cinema chain: the developer flags any message from Anthropic and assumes that a newly trusted certificate for the showtime server's private connection would land there.

It wouldn't. Anthropic sends no email when the certificate authorities (CAs) of a Claude Enterprise MCP tunnel change. A CA is what Anthropic uses to verify the proxy in the organization's network, so the chain has to watch for any CA that it didn't add. An added CA appears on the tunnel's page in **Organization settings > Tunnels** (`https://claude.ai/admin-settings/tunnels`), and in the Compliance API if that is turned on. Both records reach the organization through Anthropic's content delivery network (CDN). The developer should drop the filter, monitor those records, and also compare the tunnel's listed CAs with the ones its installs use, on a schedule.